**Copying error messages into the chat**

When a test fails or the editor flags an error, Noor copies the message, switches to the chat panel, and types a request asking Claude to repair it. She is learning TypeScript through a bootcamp project and does this many times a day.

The Claude Code VS Code extension offers a shorter route. **Fix with Claude Code** appears on editor errors, warnings, and failed tests. Selecting it puts a fix request in the prompt box, so Noor no longer has to copy the message and write the request herself.

The setting behind the action is `claudeCode.showFixActions`. It defaults to `true` and requires extension v2.1.331 or later. If Noor does not see the action, she checks her extension version and searches VS Code's settings for that name. Anyone who finds the action unwanted can turn the setting off there.